Choosing a fast preview of a lesson does not let Claude skip the groundwork. Standards grounding comes first and in full, with each call to the Learning Commons Knowledge Graph connector made exactly as written, followed by the lesson-building step. Only then may Claude sketch the preview, and sketching it ungrounded is classed as a critical failure. What the teacher receives at this point is text in chat, since no documents are created until approval triggers Step 5. These are the rules for the quick draft in the `k12-lesson-plan-creation` skill from Anthropic.